**What must be in place before Claude Tag can reach a host**

An API call, a `curl` fetch, or a package install from a Claude Tag channel is traffic leaving an isolated sandbox, so the destination host needs permission first. For a request that should carry a credential, that permission is a connector whose allowed websites match, though a domain entry can take priority over a federated connection. Without a credential, it comes from a domain entry in a bundle applied to the channel or from the network access setting of the channel's environment. Together these three settings are called the allow layers.